**A needed organization isn't offered for linking**

Suppose a Claude Platform company works through the Enterprise Frontier Safeguards setup prompts in the Verification Portal and finds that one of its organizations never appears as a linking option. That organization can't use the beta program while it remains unlinked. If the prompts also say nothing about why it's missing, the next step is to contact Anthropic support, described at support.claude.com/en/articles/9015913-how-to-get-support.